The Amazon Bedrock console route for requesting zero data retention (ZDR) for end customers (the customers your company serves) hands off to the Anthropic Verification Portal in the browser of whoever made the request. An admin who can accept Anthropic's terms then has 10 minutes to link the AWS account in that same browser. The route therefore suits a requester who is that admin. For a separate admin, switch to the AWS CLI, which gives you a link to send them.